A part-time bookkeeper for a yoga studio lines up April's PayPal sales against the studio's QuickBooks bank entries, and the last few days of the month won't match. Class packs sold at the end of April seem to have no deposits at all.

The cause is usually timing. Anthropic's Small Business plugin includes the month-end-prep skill, whose settlements reference explains that PayPal batches payouts. Its example is a sale on April 28 that may not deposit until May 2. The transaction date records when the customer paid, while QuickBooks bank entries record when money reached the account, and those can fall in different months. The reference therefore says to match PayPal records to QuickBooks by deposit date, not transaction date. Comparing on deposit date lets the bookkeeper pair those late-April sales with their early-May bank entries.